**If I run `/analyze-fx-carry`, will I have to dig through tables to find the verdict?**

No, the verdict comes first. The command, part of the partner-built LSEG Financial Analytics Plugin in anthropics/financial-services, tells Claude to open the report with the carry-to-vol ratio (annualized carry divided by at-the-money implied vol) and an overall assessment. That assessment takes one of three values: attractive, moderate or unattractive. The detailed supporting data comes afterward in tables, covering spot and forward pricing, the carry term structure across tenors, a snapshot of the volatility surface, and historical context for the pair.